**Can I resend my stored transcript untouched after losing a thread?**

*Got `thread_not_found`. I kept every message exactly as sent, cache markers included.*

Edit it first. For Claude API message threads (beta), remove `cache_control` breakpoints from earlier messages so the request stays within the limit of 4. If you place message breakpoints yourself, keep one on the last block. Leave out any response that stopped with `schema_enforcement_failed`.

Then send the full conversation, including your new messages, as a create request with `system` and, if you use them, `tools`. In this Python call, `history` is the cleaned copy:

```python
replay = client.beta.messages.create(
    model="claude-opus-5-6",
    max_tokens=1024,
    system="You are a support agent for Acme. Keep replies short.",
    messages=history,
    thread={"type": "create"},
    betas=["message-threads-2026-08-12"],
)
```

Use `replay.id` as `previous_message_id` on the next turn.